**Q: Every morning I paste the same request into Claude to catch up on Slack. Can it just do that automatically, even if my computer is shut down?**

Ask Claude to run the task on a schedule. In the unified Claude experience, where chat and Claude Cowork share one conversation, connect Slack and then say "Every weekday at 8 AM, summarize new messages in my team's Slack channels." Claude runs the task each weekday morning and writes a new summary every time.

Scheduled tasks can run in the cloud, so they keep going when your computer is off. Claude reaches local files, the built-in browser, and computer use only while Claude Desktop is open. Unified Claude is on Pro, Max, and Ultra plans, and on Team and Enterprise plans with **Chat and Cowork unified** turned on.